Sheet-music PDFs are what a choir director's rehearsal planner sends to Claude, and the module that assembles those beta requests annotates its helpers with a type from the SDK. After installing version 1.x of the `anthropic` Python SDK, the module breaks at its import, because `BetaBase64PDFBlockParam` has been removed from `anthropic.types.beta`.

This one is a pure rename. `BetaRequestDocumentBlockParam` lives in the same module and is an identical type, so the request-building logic needs no redesign.

```python
# 0.x
from anthropic.types.beta import BetaBase64PDFBlockParam

# 1.x
from anthropic.types.beta import BetaRequestDocumentBlockParam
```

Change every reference as well as the import line, including annotations elsewhere in the project. Once 1.x is installed, a type checker such as `pyright` or `mypy` flags nearly all of the upgrade's required edits, which makes its output a good cross-check for stragglers.